An IT technician at a veterinary research institute has installed a pipeline tool on a shared machine that has been in service for years. She suspects that the runtime already on the machine is too old for it.

According to the installation guide of the nextflow-development skill in Anthropic's bio-research plugin, Nextflow requires Java 11 or later. The guide checks the install with two commands, one for Nextflow and one for Java:

```bash
nextflow -version
java -version  # Requires 11+
```

If the Java version turns out to be wrong, the guide's fix is to point the `JAVA_HOME` environment variable at Java 11:

```bash
export JAVA_HOME=/path/to/java11
```

Here `/path/to/java11` is a placeholder, so the technician replaces it with the location of Java 11 on her machine.